Claude Opus 5.6, built for long-running agentic coding and knowledge work, accepts all five levels of the effort parameter: `low`, `medium`, `high`, `xhigh` and `max`. Its adaptive thinking is always on, which makes effort the main control over thinking and request cost. Set `medium`, the default, explicitly at first and then test the rest on your own tasks. Choose `low` where quality holds, and a higher level where better quality justifies the cost.